A computer science student building a Zoom sign-in for a class project asks for a token and gets back a web page instead of data. On another attempt the response is a 404. She suspects her secret is wrong and is about to replace it.

The OAuth 5-Minute Preflight Runbook in the partner-built Zoom plugin for Claude points to a different check. Zoom OAuth uses two separate endpoints:

- Authorize URL: `https://zoom.us/oauth/authorize`
- Token URL: `https://zoom.us/oauth/token`

The runbook treats a 404 or HTML response to a token request as a sign to check which endpoint is being called. The student opens her code, finds the address that the token request uses, and compares it with the full token URL above. The runbook's quick probes describe the healthy result: the token endpoint returns JSON containing `access_token`.